**Writing a test fixture for my attestation handler. Is the person's email top-level or nested, and what else is in the object?**

The email is nested under `actor`. Each element of `data` from the Compliance API Activity Feed is one activity, and a Security posture activity looks like this:

```json
{
  "id": "activity_01Hq7ZtYc4Vb2NmKx8RsPd3W",
  "type": "org_security_control_attestation_updated",
  "created_at": "2026-10-20T15:04:00.220114Z",
  "organization_id": "org_01JuY4bkwkH1x4PodBJaWmh2",
  "organization_uuid": "91012d09-e48b-438e-a489-1bebfd8fa6f9",
  "actor": {
    "type": "user_actor",
    "email_address": "priya@example.com",
    "user_id": "user_01WxYzAbCdEfGhJkMnPqRsTu",
    "ip_address": "192.0.2.34",
    "user_agent": "Mozilla/5.0..."
  },
  "control": "directory_sync_enabled",
  "action": "attested",
  "status": "accepted_risk"
}
```

Here `actor` identifies the person who attested. Note the two `type` fields: the outer one is the activity type, and the inner one is `user_actor`. Security posture events have more fields and values than this example shows, so have the handler pass through values it doesn't recognize.